**Claude Tag Terraform resources declare complete settings**

A Claude Tag channel or workspace resource in Anthropic's Terraform provider declares the complete settings of one Slack channel or one Slack workspace. Terraform clears any setting that you leave out, with one exception: a channel's reply mode. Once a setting is cleared, an inherited value applies, such as the workspace's value in a channel. These resources call the Claude Tag API, which is in beta for Claude Enterprise organizations only.